**`set -e` in a shell `spawn-runner` hook**

`set -e` makes a shell `spawn-runner` hook, the script that starts on-demand runners in Claude Code self-hosted environments (public beta on Team and Enterprise plans), stop at a failing command and exit with that command's status. Many statuses are 2 or higher: `127` for a command that isn't installed, `22` from `curl --fail` on an HTTP error. The orchestrator blocks the session at that first failure, even if a retry could have cleared it. It stays blocked until a user sends it a new message or an Owner selects **Retry** in the environment's **Activity** tab.